**Q: New to Claude Code here. A colleague told me it can change models by itself when a request gets flagged. Is there an environment variable that stops that?**

There is: `CLAUDE_CODE_DISABLE_REFUSAL_FALLBACK`. Claude Code has an automatic model switch that applies when a safety classifier flags a request, and setting this variable to `1` turns that switch off.

```bash
export CLAUDE_CODE_DISABLE_REFUSAL_FALLBACK=1
claude
```

This is the same behavior that the `switchModelsOnFlag` setting controls, so you may meet it under that name in a settings file. The `export` line lasts for the current terminal session. To apply it to every session on macOS, Linux or WSL, add the line to `~/.bashrc`, `~/.zshrc` or your shell's profile file.